Anglers at a fishing derby see the weigh-in standings on a web page, while the organizers keep a copy on disk. The standings sit in a CSV held by Claude, and the C# developer wonders whether the two uses need different fetching code.

The same Claude Files API method serves both. `client.Files.Download` returns an `HttpResponse`, and that response offers two readers. `ReadAsString()` reads the content as a string, which suits the web page. `ReadAsStream()` gives a `Stream`, which suits the archive copy:

```csharp
using var download = await client.Files.Download("file_011CNha8iCJcU1wXNR6q4V8w");
await using Stream body = await download.ReadAsStream();
await using FileStream target = File.Create("output.csv");
await body.CopyToAsync(target);
```

The choice of reader comes after the download call returns. Anthropic C# SDK 12.41.0 or later is required, with no beta header.